Getting your chats into the sidebar and your projects under Projects on a new computer takes the zip file you exported from Claude Desktop on the old one. This applies to Claude for Government, if your organization allows such a move. Go to Settings, then Import and export, and work through Import, Choose file, the zip file itself, Continue, and Import. A closing dialog tells you what arrived. Along the way, the app asks if the export is yours, and for a file you made yourself the answer is Import as my own.